Three prompts against one research paper, such as a summary, a list of open questions and a glossary, all need the same PDF. Attaching it afresh to every Claude Messages API call repeats the upload three times. The alternative is to store the paper once and let each request's content block carry only a `file_id` that identifies it. Claude Platform provides this through the Files API, which is unavailable on Amazon Bedrock and Google Vertex AI. Reuse saves the repeated upload, while the content used in each message is still billed as input tokens.